**How does a message reach the whole team?**

*Is there a broadcast for Claude Code agent teams? And does something have to pass messages along?*

Delivery takes care of itself: once a teammate sends a message, Claude Code gets it to the recipient automatically. Addressing is one to one, however. Each message targets a single teammate, identified by name, so telling everybody something means sending a separate message to each recipient. With three reviewers to update, that's three messages. One caveat applies in auto mode, where the classifier reviews `SendMessage` messages and any that it blocks go undelivered. Agent teams, in which several Claude Code instances work under one lead session, are experimental and stay off until you set `CLAUDE_CODE_EXPERIMENTAL_AGENT_TEAMS=1`.